# Before and After: Shrinking a "Verify Twice" Rule for Claude Opus 5

A good prompt edit keeps the safeguard and drops the ritual around it. The edit below comes from `/claude-api prompt-audit`, a command of the Claude API skill shipped with Claude Code, run on a support-desk agent that targets Claude Opus 5. The command reads prompts and request code, reports material written for a different model, and offers changes as a diff. This is one hunk:

```text
-After any refund or escalation, verify twice before submitting: re-fetch
-the order, re-check every figure in your reply against the fresh lookup,
-and review the reply a second time for errors.
+Before submitting a refund or an escalation, re-fetch the order and confirm
+every figure in your reply matches the fresh lookup.
```

**What survived.** The agent still re-fetches the order and still matches each figure against that lookup before a refund or escalation goes out.

**What went.** The words "verify twice" and the second review of the reply are gone.

**Why it matters.** Phrases like "verify twice" and "be maximally thorough" are typically added to compensate for an older model. A newer model obeys them to the letter, and you pay for extra tool rounds and extra writing that add no accuracy. When Anthropic removed "verify twice" in its support-desk evaluation, Claude Opus 5's cost per ticket fell. Deleting "be maximally thorough" saved nearly as much.

**What stayed untouched.** The command also lists what it deliberately skipped. Here that was the refund window, the tone requirement and the quality bar, so the developer reviews a patch and not a rewritten prompt.

**What else it flagged.** The same run caught two pairs of clashing rules. Line 15 required confirmation before every refund while line 17 required immediate processing of every eligible refund. Line 19 demanded both a complete recap and a maximum of three sentences.